**Exercise set: predicting tool names in the Anthropic Java SDK**

Background: when a Java class is registered as a tool on a beta Messages request, the Anthropic Java SDK builds the tool name from the class's simple name. Camel case becomes snake case and all letters end up lowercase. Claude's tool calls carry that string, and `toolUseBlock.name()` hands it to your code.

*Questions.* What name results from each class?

1. `GetWeather`
2. `ParseJSON`
3. `MyJSONParser`
4. `S3Upload`
5. `Base64Encode`
6. A class annotated `@JsonTypeName("base64_encode")`

*Answers.*

1. `get_weather`. The `W` follows a lowercase letter, so an underscore precedes it.
2. `parse_json`. Only the `J` comes after a lowercase letter; `S`, `O` and `N` get nothing.
3. `my_json_parser`. The `P` has an uppercase letter on its left and a lowercase letter on its right, which is the second situation that earns an underscore.
4. `s3upload`. An uppercase letter after a digit fits neither situation, so no underscore appears.
5. `base64encode`, for the same reason as item 4.
6. `base64_encode`. The SDK takes a `@JsonTypeName` value exactly as written and skips the conversion.

*Why it matters.* A dispatcher usually compares the name first, then uses `BetaToolUseBlock.input(Class<T>)` to parse the call's JSON parameters into the tool class and runs a method that you wrote on it. For an unannotated `Base64Encode` class with an `execute()` method, the comparison has to use the derived spelling:

```java
private static Object callTool(BetaToolUseBlock toolUseBlock) {
    if (!"base64encode".equals(toolUseBlock.name())) {
        throw new IllegalArgumentException("Unknown tool: " + toolUseBlock.name());
    }
    Base64Encode tool = toolUseBlock.input(Base64Encode.class);
    if (tool == null) {
        throw new IllegalStateException("No input parsed");
    }
    return tool.execute();
}
```